A test session decides whether a restored self-hosted Claude Managed Agents deployment goes back into service. After the database backup is restored and the sandboxes are started, start a session and ask the agent to run a command. A command that runs is the signal to start your clients again. A command that doesn't run means the clients stay stopped while you troubleshoot the deployment.